**Briefing: the Bitpanda Claude Plugin**

Bitpanda has an entry in the Claude plugin marketplace at claude.com/marketplace/plugins/bitpanda. It appears under the tagline "Build with Bitpanda", with an "Add to Claude" link beneath it. The product's full name is the Bitpanda Claude Plugin.

*Stated purpose.* According to its marketplace listing, the plugin provides skills that enable the assistant, Claude, to do five kinds of work on Bitpanda:

1. Analyse the user's portfolio.
2. Monitor live crypto markets.
3. Query account data.
4. Track asset prices.
5. Evaluate trading performance.

These five abilities are the listing's own description of what the plugin's skills offer.

*Tools.* Alongside that description, the listing names twelve tools. Their identifiers divide evenly by prefix, with six that begin with `get_` and six that begin with `list_`.

| Prefix `get_` | Prefix `list_` |
|---|---|
| `get_portfolio_history` | `list_assets` |
| `get_portfolio_holdings` | `list_available_currencies` |
| `get_ticker` | `list_operation_history` |
| `get_api_key_info` | `list_cards` |
| `get_crypto_asset_networks` | `list_card_transactions` |
| `get_margin_leverage_multipliers` | `list_earn_configs` |

*Reading the names.* Two identifiers contain the word "portfolio": `get_portfolio_history` and `get_portfolio_holdings`. Two refer to cards: `list_cards` and `list_card_transactions`. Two end in "history": `get_portfolio_history` and `list_operation_history`. The word "asset" occurs in `list_assets` and `get_crypto_asset_networks`. The marketplace entry gives each tool by name only, so these groupings rest on the wording of the identifiers.